A developer at a travel startup likes the answers that Claude Fable 5.2 gives in his booking assistant, but customers sit watching long replies arrive and he wants the text to come out sooner. Switching to another model would mean giving up the performance he chose Fable 5.2 for.

Fast mode is meant for this case. Anthropic made it available for Claude Fable 5.2 on November 9, 2026, for people who want Fable 5.2 performance and more speed. It speeds up the model's output by as much as 2.5 times. That figure is a ceiling, stated as "up to 2.5 times the output speed." He turns it on by setting `speed: "fast"` on his Messages API requests and pays $16 per million input tokens and $80 per million output tokens.